# How to sign out a shared computer remotely in Claude for Government

Each sign-in to Claude for Government, in a browser or in a Claude application, creates its own session. If you left a shared computer signed in, you can end that session from somewhere else. The steps work for anyone with a Claude for Government account.

1. Open the web portal and go to the **Sessions** tab, which lists your active sessions.
2. End the session. Selecting **Sign out** on a row ends that one session. Selecting **Sign out *N* other sessions**, found below the list, ends all of them except the one you are using. Neither button affects your current session.
3. Choose carefully before you select either button. No confirmation prompt appears, and the revocation happens as soon as you select it.
4. If you are concerned that someone could sign back in on that computer, contact your agency's identity team and ask them to end your single sign-on session, which is the session held with your agency's identity provider.

## Why step 4 matters

Revoking a session from the Sessions tab leaves the agency's single sign-on session untouched. A person at the shared computer who tries to sign back in may be let straight through by the identity provider without entering a password. Sign out in the Sessions tab first, then contact the identity team.

## What the other computer experiences

No live message goes to the remote browser or application. It is refused the next time it tries to use the revoked session, and it then asks for a new sign-in. A request already in flight at the instant of revocation may finish, but no new request can start.